**Matching teaching concerns to Pensive's features: a guide for instructors**

Pensive is a Claude-powered AI Teaching Assistant (AI TA) for university courses. Its Claude case study links several common instructor concerns to specific parts of the platform.

**If grading is starting without a clear rubric,** the relevant feature is AI grader calibration. Co-founder Yoonseok Yang noted that instructors often begin in that position. Pensive processes every submission, groups them by common mistakes and shows representative samples with preliminary AI grades. By revising the rubric and giving feedback, the instructor in effect trains the grader to match their own judgment.

**If the worry is students asking for hints without thinking,** look at the instructor-controlled AI policy settings. One of them requires students to explain their thought process before getting hints. With it enabled, Yang said, a student who keeps pressing the hint button without describing an approach finds that Claude insists on seeing their work first. His statement did not specify a Claude version.

**If quiet students may be struggling unnoticed,** Pensive's view into classroom activity applies. According to Yang, instructors can see each group's activity and the points where students get stuck, which makes targeted intervention possible. The case study says this helps identify struggling students who might otherwise remain silent.

**If evidence from a large course is needed,** there is a paper that Yang published with UC Berkeley researchers at SIGCSE 2025, a top CS Education conference. It covers a deployment of the Pensive AI TA in an 800-student CS1 course at UC Berkeley, where Yang said student satisfaction, collaboration and question volume rose significantly.